# Briefing: license agreements and review in anthropics/k12-teacher-skills

Two conditions stand between a proposed change and its acceptance in anthropics/k12-teacher-skills, the GitHub repository for the agent skills included with Claude for Teachers. One is a signed license agreement and the other is a maintainer's review. Both are set out in the repository's CONTRIBUTING.md.

**The Contributor License Agreement.** Signing the Contributor License Agreement (CLA) is mandatory before the project can accept a contribution. The prompt comes from the CLA bot when a person opens their first pull request, and a reply to the bot's comment serves as the signature. The guide calls this "a one-time requirement per contributor."

**The Corporate CLA.** A second agreement applies in a narrower case: the person is contributing on behalf of their employer, and that employer may have rights in the contribution. The employer should then sign the Corporate CLA. The two agreements differ in who signs and in how signing begins:

| | CLA | Corporate CLA |
|---|---|---|
| Signer | The contributor | The employer |
| How it starts | Bot prompt on the first pull request | Contacting opensource-cla@anthropic.com |

**Review.** No pull request merges without review from one maintainer or more. On timing, the maintainers write, "We aim to provide initial feedback within a week or two." That figure is a stated aim, and it concerns the first feedback rather than the merge.

**Questions.** Contributors who have questions are directed to open a discussion on GitHub.